A travel agency's chatbot always has the customer's tour description loaded, while ferry schedules are looked up only when someone asks. The developer assumed that preloaded text and live lookups needed separate conversations to get attributed answers.

One conversation in the Claude Messages API handles both. A `search_result` content block holds your own content with a `source` and `title` for Claude to cite, and it can arrive in two ways: directly in a user message, or inside a tool result from a custom tool. The two can be mixed freely in the same conversation.

The tour description goes in the first user message, and the schedule tool returns its findings as further `search_result` blocks. Claude cites from either origin, and a single answer can cite both. Every search result in the request needs the same citation setting, so each one sets `citations.enabled` to `true`.